**Keeping cache reads comparable between effort settings**

Uneven prompt cache reads can blur a cost comparison between Claude API effort settings. Two habits address this. First, work through the whole sample in a fixed sequence at a single setting, and only then move on to another. Second, inspect the cache meters afterward; where a material gap remains, report it and lean on output-side cost when judging the settings. Both habits belong to the mechanics of an effort sweep over `output_config.effort`.